**When Miro's influencer manager was swamped before using Claude Cowork, was the trouble big creative problems in the content?**

No, it was small mechanical errors at volume. Nicole Judson, Influencer Marketing Manager at Miro, managed nearly 90 influencers across three events in Miro's global event series, aiming to treat each event as a tentpole moment. In practice that meant having all influencer content live within 48 hours. The errors she caught were often minor, such as capitalizing "Sidekicks" or naming the event "Canvas 26" rather than "2026 Miro Canvas." Multiplied across nearly 90 creators on a compressed timeline, she said, those fixes consumed an enormous amount of time on things that don't require creative judgment. That was the bottleneck she brought to Claude Cowork.